**If a ticket bounces once and then lands with the right team, I count it as correctly routed. Fair?**

Not under the usual definition. Routing accuracy covers tickets assigned to the appropriate team or individual on the first try, typically expressed as a percentage of total tickets. Industry benchmarks often aim for 90–95 percent, though the figure can vary with the complexity of the support structure.

The bounced ticket belongs in the rerouting rate, which shows how often tickets need reassignment after initial routing. Aim for below 10 percent; top-performing systems reach 5 percent or less. Both criteria can be useful for a Claude-based router and for routing that involves no LLM.